**Automating administration from an AWS account**

Looking for a secret to put in its deployment pipeline, a ski-resort concierge app's team searched for an Anthropic administrator key. The app runs on Claude Platform on AWS, and the pipeline has to create a separate project area per environment and pull spending figures.

Such a key would not help. On Claude Platform on AWS, Admin API keys and OAuth tokens don't work; requests go through Amazon's gateway, signed with the user's AWS credentials.

Of the Admin API, which manages the organization itself, four endpoint groups work there: workspaces, external keys for customer-managed encryption keys (CMEK), telemetry destinations, and usage and cost analytics. Both pipeline tasks are covered. For the beta analytics endpoints, the IAM actions `ListAccountUsage` and `ListAccountCost` authorize the calls, and each request covers only the workspaces in its endpoint's region.